A vice president at an advisory practice has a brief, some financials, and a pile of deal documents, and she needs a presentation. Before trusting software with it, she wants to know the steps between upload and finished slides.

Strib Walker, Rogo's Head of Product, walked Anthropic through a typical workflow in Felix, Rogo's agent orchestrator. The user starts with guidance and raw inputs: financials, documents, a banker brief, or other data room materials. Research is then conducted within the platform, and financial data is pulled and substantiated directly from the inputs. Supporting materials and backups are built alongside the core narrative. Rogo then shells out the deck and starts populating it with the appropriate inputs. Because the output is almost always a deck or a financial model, Walker said Rogo needed "structured PowerPoint and Excel output at institutional quality, not a generic approximation of it."